**I assumed Claude's approving reviews always come from `claude[bot]`. Why do I see `claude-approvals[bot]` on some PRs?**

Claude Approvals uses two accounts, depending on the pull request. In both cases, the review is posted only when your Approvals policy lets Claude approve.

- In github.com repositories where the Claude GitHub App reports the **Claude Approvals** check, the approving review comes from `claude[bot]`.
- On a pull request that `claude[bot]` opened, the approving review comes from `claude-approvals[bot]`, once you add the Claude Approvals GitHub App.

A review from `claude-approvals[bot]` therefore fits the second case. If your team has `claude[bot]` opening pull requests and wants Claude's approval on them, add that second app. Approvals is in public beta on Team and Enterprise plans.